Finding the calls that fetch raw responses is only part of the raw-response work when a project moves to `anthropic` Python SDK 1.x. A module may also import or annotate with a response class that 1.x removed, and a search for call sites is not aimed at those lines. The inventory therefore uses three strings. Call sites are matched by `with_raw_response`, while references to the removed class are matched by `LegacyAPIResponse` and `_legacy_response`.